Long answers stream onto the screen in a home-renovation advisor, and short one-shot Claude calls estimate paint quantities alongside them. The developer created one pool of six threads and handed it to the client for both jobs. With six advice panels open, paint estimates hang until a panel finishes.

The Anthropic Java SDK has two relevant settings. `completionExecutor`, available in the latest version of the SDK, starts async requests, processes their responses and runs chained callbacks. `streamHandlerExecutor` runs the handlers of async streams. Each async stream keeps a `streamHandlerExecutor` thread until the stream ends. When both settings point at the same bounded executor, a few streams can claim every thread and delay all other async calls, as happened to the estimates.

The fix is to stop passing one bounded executor to both settings, so that open streams cannot use up the completion executor's threads.